Three protections stay on student-facing output whatever a clinic supervisor writes in a practice-area guide: the AI-assisted header, the confidence flags and the verification prompts. They are treated as shared-guardrail baselines, so no guide can tell a student skill to drop them. A supervisor can shift the pedagogy posture among `assist`, `guide` and `teach`, but a guide "changes posture, not guardrails". That wording and the rule behind it come from the `/legal-clinic:build-guide` skill in the legal-clinic plugin of Anthropic's claude-for-legal repository.